Hana's analytics team reaches Claude through Google Cloud (Anthropic managed). She found a snippet for checking an agent's saved-notes container, but it points at api.anthropic.com with an Anthropic key, and she signs in with gcloud.

The Google Cloud (Anthropic managed) form of the beta Retrieve a Memory Store request differs in its URL and token. A memory store is a named container for agent memories, scoped to a workspace. Here the project ID and workspace ID are both part of the path, and the bearer token comes from gcloud:

```bash
curl https://claude.googleapis.com/v1/projects/$ANTHROPIC_GOOGLE_CLOUD_PROJECT/locations/global/workspaces/$ANTHROPIC_GOOGLE_CLOUD_WORKSPACE_ID/invoke/v1/memory_stores/$MEMORY_STORE_ID \
    -H 'anthropic-version: 2026-10-21' \
    -H 'anthropic-beta: agent-memory-2026-07-22' \
    -H "Authorization: Bearer $(gcloud auth application-default print-access-token)"
```

Hana sets the project, workspace and `memstore_...` ID variables. The location segment is `global`, and the usual `/v1/memory_stores/` route follows `/invoke`.